**Two of our workers raced and sent the same old refresh token a few seconds apart. One got `invalid_grant`. Did we just disconnect the customer?**

Not if everything arrived within 30 seconds of the token being replaced. In Claude Platform OAuth Linked billing (beta), a replaced refresh token resent inside that window gets `invalid_grant` and leaves the connection, the record tying the customer's Claude organization to your user profile, in place in two cases:

- It is any resend after the first one.
- It is the first resend, but the token was under 30 seconds old when it was replaced.

Stop sending that token either way. Past 30 seconds, the same resend ends the connection and revokes every token.